An aquarium-keeping app keeps repeating forum folklore about water chemistry. Its developer added "only use reputable sites" to the system prompt, yet wants a real control over where Claude can go.

Web domain restrictions on Claude Platform provide that control. They are lists of allowed or blocked domains, and they govern which sites two server tools can reach. The web search tool lets Claude search the web for current information. The web fetch tool lets Claude get the full content of web pages and PDF documents at given URLs.

The developer can put trusted aquarium societies and equipment makers on an allowed list, or put the troublesome forums on a blocked list. The restrictions cover both tools: searching for a fish's preferred temperature and fetching a filter manual in PDF form.